The details pane of a plugin, reached from **Installed** in Claude Code's `/plugin` panel, lists what that plugin contains. It settles the case of a plugin published by someone else that loads with no error while its skills never show up after you type `/`. If the pane lists no skills, the plugin has none to offer.